**A cloud task waiting on a card**

Kwame, a product manager, started a Claude Code cloud session to update his roadmap tool. At claude.ai/code the task has paused, and a card asks him to sign in.

The card is an elicitation request: a Model Context Protocol (MCP) server needs something from him, such as a value or a sign-in. When the request appears as a card at claude.ai/code or in the Desktop app's **Code** tab, it is answered on the card:

* **Form mode**: fill in the fields, then click **Submit**.
* **URL mode**: click **Open link**, finish the flow that opens, then click **I’m done, continue** on the card.

Kwame's card is in URL mode, so he opens the link, signs in, returns, and clicks **I’m done, continue**. To refuse, he would click **Decline**. Claude continues once the server responds.